**We're planning a Claude Cowork rollout and I'm curious how Airtree trained its people. What did the training look like, and how did it land?**

At Airtree, a venture capital firm, the Data Lead built a one-hour course tailored to the firm's different functions. Partner Jackie Vullinghs told Anthropic that each step compounded: the course started with the basics, then connected tools the team already used, and built up to creating Skills, which Airtree staff use to automate routine tasks. By the end, Vullinghs said, the team was genuinely enthusiastic, unlike in typical tool rollouts. The reaction was not "this seems useful" but "this is going to change how I work."